Claude Haiku 5.5 is the model behind risk detection, the feature that reviews agent sessions for risky behavior on a self-hosted Claude Managed Agents server. Reviews are calls to this model, and they are made through your inference provider. The checks are billed to your organization, with the details given in the risk detection pricing information.